**The agent stays unchanged when a model update is rejected**

Nothing about an agent changes when Claude Managed Agents (beta) turns down a model update over a setting that the new model can't use. For instance, sending `"speed": "fast"` together with the ID of a model that doesn't support fast mode leaves the agent on its existing model and settings. Remove or adjust the setting and send the update again. The API signals this rejection with a 400 error.